Delivery in the Model Context Protocol (MCP) has two owners, depending on the layer. Application-level delivery semantics, together with subscriptions, event callbacks, durable execution and Tasks, belong to the Tasks and Events WG. When Tasks or durable execution rely on binding behavior, stateless operation, request association or multi-round-trip requests, that group coordinates with the owner of the other layer. Carriage and guarantees specific to a binding belong to the MCP Transports Working Group.